**Sending a workspace ID with an organization-scoped API key**

With a Claude API key scoped to the organization, a workspace is identified in the `anthropic-workspace-id` request header. The `ant` CLI offers two equivalent ways to fill that header with a `wrkspc_...` ID: set `ANTHROPIC_WORKSPACE_ID` in the environment, or pass the global `--workspace-id` flag. The same flag name appears on Admin API commands with another meaning, since on those commands it identifies the workspace being managed.